A game studio has a GitHub Actions pipeline that asks Claude to draft patch notes for each release. The job currently uses a credential belonging to one engineer, and the team wants the pipeline to have an identity of its own.

Workload Identity Federation (WIF) is the Claude API authentication method for code in CI, or on a server or cluster, provided an identity provider is available. An identity provider is a service that gives a workload a signed token saying what it is. GitHub Actions does this, as do AWS, Google Cloud and Kubernetes.

With WIF, the pipeline acts as a service account, which is a named identity in the studio's organization that isn't a person. Its access is scoped to one workspace. An organization admin sets up WIF in the Claude Console, following the guide for the studio's identity provider.